# How Claude caches OAuth metadata for connectors behind an MCP tunnel

An MCP tunnel in Claude Enterprise carries a connector's requests from Claude to an MCP server through a tunnel stack that the organization runs. When that server uses OAuth, Claude reads OAuth metadata and keeps a saved copy. Nobody in the organization can clear that copy, so an edit to the metadata takes effect only when Claude reads it again at a sign-in.

Two of the methods by which Claude finds OAuth endpoints matter here: a Tunnel OAuth configuration, which is set with an Owner (Owner or Primary Owner), and split metadata. Under either method, Claude saves the metadata of the MCP server and the metadata of the authorization server together. The refresh time depends on whether both documents can be read:

- **Both reads succeed.** At sign-in, Claude reads both documents again if the saved copy is more than 5 minutes old.
- **Either read fails.** Claude can go on using the saved copy for up to 24 hours. A correction to either document, such as a fix to `resource`, has to wait.

The issuer and endpoints entered in a Tunnel OAuth configuration stand apart from this cache, and the saved copy has no effect on them. They have their own validation, however. The **Token endpoint** field accepts only two kinds of URL: one under `tunnel.anthropic.com`, or one on the origin of the **Authorization endpoint** value.

The first kind solves a common failure. When sign-in succeeds in the browser but the connector never connects, the usual cause is a token endpoint that Claude can't reach. Routing the authorization server through the tunnel and putting that route's tunnel hostname in **Token endpoint** sends the token exchange through the tunnel. Members have to connect again afterward.